**A custom skill that stops loading on a Mac in Claude Code**

A start-up notice asking for a rename, together with a personal skill or command that no longer loads, can point to a name clash introduced in Claude Code version 2.1.332. It happens on a Mac where computer use is on and the skill or command is called `computer-use`, which that release made a reserved skill name under those conditions.